**My Claude Enterprise cost report filters on chat and Cowork, and I thought that covered everything people do in claude.ai chat. Why is it lower than the unfiltered total?**

One likely gap is Chat and Cowork unified, which brings Cowork's features into claude.ai chat. The Claude Enterprise Analytics API treats it as its own product value, `chat_cowork_unified`, and reports most of its activity there instead of under `chat` or `cowork`. A cost or usage report filtered by product omits that usage unless `products[]` lists the value explicitly. List parameters are repeated once per value, so add it to the query string:

```
products[]=chat&products[]=cowork&products[]=chat_cowork_unified
```

With the third value included, the filtered report contains the Chat and Cowork unified usage as well.